**Q: Legal-builder-hub's cold-start interview is a first-install thing only, right? Run it once and never again?**

No. A fresh install is only one of the occasions that the `cold-start-interview` skill, part of the legal-builder-hub plugin in Anthropic's anthropics/claude-for-legal repository, is written for. Its description also says to use it when a user says "get me started" or "what should I install", and to re-run the integration-availability check after an MCP connector has been added or removed. The argument hint in the skill's front matter lists two optional arguments:

```
argument-hint: "[--redo] [--check-integrations]"
```

`--check-integrations` repeats only the integration check. `--redo` runs the interview even when the plugin's configuration is already fully populated.